How do you know the server came back properly after `docker compose up -d --force-recreate cma-server`? On a Docker Compose deployment of self-hosted Claude Managed Agents, the sign to look for is the word `healthy` in the output of `docker compose ps cma-server`. When that word is missing, the next command to run is `docker compose logs migrate cma-server`.